While tidying the Python code behind a law-school moot-court practice partner, Isabel Moreau trims what looks like clutter: the trailing numbers on an experimental feature's name. The next request fails.

Those numbers belong to the name. Claude API betas (experimental features) are typically called `feature-name-YYYY-MM-DD`, and an invalid name gets a `400` error. Whether the value goes in the raw `anthropic-beta` header or in the SDK's `betas` list, it should be copied whole from the feature's documentation, date included.

For the context editing beta, the Python SDK call looks like this:

```python
client = Anthropic()

response = client.beta.messages.create(
    model="claude-opus-5-6",
    max_tokens=1024,
    messages=[{"role": "user", "content": "Open the argument."}],
    betas=["context-management-2025-06-27"],
)
```

The SDK takes the name from `betas` and sends the `anthropic-beta` header on her behalf.